A supervising attorney who wants Claude to read documents from Downloads, Documents or Dropbox can be blocked by a project-scoped install, which limits reading to the current directory. To surface this early, Claude is instructed to give a single warning, before any orientation, whenever it notices it is working inside a project. The attorney chooses between moving files into the project folder and pausing to reinstall user-scoped, following QUICKSTART.md. Nothing is said when the working directory is the user's home. This step is the install scope check in the cold-start-interview skill of Anthropic's legal-clinic plugin, part of the claude-for-legal repository.